**`web_fetch` and `web_search` on Amazon Bedrock**

`web_fetch` and `web_search` are not supported in Claude Managed Agents sessions on Amazon Bedrock (beta). This matters when a `POST /anthropic/v1/sessions` request replaces the agent's tool list through the `tools` field of an `agent_with_overrides` object. Any `configs` entry in that list that names one of the two tools makes the request fail with a 400 error, so leave such entries out.